**Can I export a Claude Docs document with the Compliance API, and will the comments and history come along?**

You can export the current text, but nothing of the comments or history. Downloading Claude Docs through the Claude Enterprise Compliance API is in beta. Find the document with List code artifacts, where its `artifact_type` is `claude_docs`, and then call:

```
GET /v1/compliance/apps/code/artifacts/{artifact_id}/content?multi_file_format=zip
```

The response is a ZIP archive containing one Word (.docx) file for each tab that holds text. Three things are left out of the archive: comments, uploaded files, and edit history.